A teaching assistant named Devendra is preparing a lab handout on stopping destructive shell commands, and he wants to show students the settings of one complete rule, line by line.

He can use `block-dangerous-rm`, an example rule from the hookify plugin in the anthropics/claude-plugins-official repository. Hookify rules are markdown files that begin with YAML frontmatter, the block of settings between two `---` lines. This rule needs five fields:

```yaml
---
name: block-dangerous-rm
enabled: true
event: bash
pattern: rm\s+-rf
action: block
---
```

The `name` field identifies the rule, and `enabled: true` marks it as switched on. With `event: bash` the rule watches bash events, `pattern` holds the regex `rm\s+-rf` that it looks for, and `action: block` sets what happens on a match. Devendra can print the block as it appears in `plugins/hookify/examples/dangerous-rm.local.md`.